With the memory tool turned on, a Claude API application lets Claude carry information from one conversation into later ones. The tool presents Claude with a directory of memory files that survive the end of a session. Claude 4 and later models can create new files there, read existing ones, update their contents and delete them. Because the tool is client-side, the application runs those operations on its own storage. The request entry that adds the tool is:

```json
{"type": "memory_20250818", "name": "memory"}
```